Stephen Paul Marsh is the person whom Anthropic's guide on Zero Trust for AI agents credits with first formalizing the Zero Trust concept. According to the guide, he did so in 1994, in his doctoral thesis at the University of Stirling. The guide treats that thesis as the root of Zero Trust, the security approach that replaces perimeter-based security with the premise "trust nothing, verify everything, assume breach has already occurred."